Porting a tool-using Claude API application to Rust means writing its loop by hand. If the original design relied on an SDK helper to run the tool-use cycle, there is nothing equivalent to call in the beta `anthropic` crate, Anthropic's official Rust SDK. Tool use is still done from Rust, with the program's own manual loop in control. The missing helper is the one known as the tool runner.